Kwame, a backend developer, wants a chart that separates spend by humans from spend by automation, and he has been guessing from ID prefixes. The Claude API's Get Cost By Dimension endpoint (`GET /v1/organizations/analytics/cost`, beta) labels each actor, the identity that usage is attributed to, with a `type`:

- `user_actor`, with a tagged `user_id`
- `service_account_actor`, with `service_account_id`
- `federated_actor`, with `provider` and `subject`
- `api_actor`, with `api_key_id`

For a chart by kind, he can skip individual identities and group by `actor_type`:

```http
GET /v1/organizations/analytics/cost?starting_at=2026-09-01T00:00:00Z&group_by[]=actor_type
anthropic-beta: analytics-usage-cost-2026-08-24
```

`group.actor_type` takes the same four values and matches `actor.type` when `actor` is set. It is populated only when `actor_type` is in `group_by[]`, so grouping by `actor` alone leaves it unfilled, and Kwame would read `actor.type` instead.